**Derived metrics in the S&P Global tear-sheet skill**

The equity research reference file of the S&P Global tear-sheet skill, kept in the anthropics/financial-services repository, tells Claude how to fill the derived rows of the Financial Summary table. Its instruction reads: "Compute derived metrics (growth %, margins) from raw data rather than querying separately." Rows such as Revenue Growth %, Gross Margin % and EBITDA Margin % are therefore calculated from figures already retrieved, without an additional data query.